**How to turn on Claude Code telemetry and send it to Prometheus**

These steps follow Kashyap Coimbatore Murali's Claude Code ROI guide in the anthropics/claude-code-monitoring-guide repository.

**Step 1: Confirm that metrics are emitted.** Enable telemetry, choose the console exporter, set the export interval to 1000, and run a trivial prompt.

```bash
export CLAUDE_CODE_ENABLE_TELEMETRY=1
export OTEL_METRICS_EXPORTER=console
export OTEL_METRIC_EXPORT_INTERVAL=1000
claude -p "hello world"
```

**Step 2: Read the output.** Metrics should print to the terminal. The resource attributes identify the sender with `service.name` set to `claude-code` and a `service.version` (`1.0.17` in the guide's sample). Look for a metric named `claude_code.cost.usage`. Its type is `COUNTER`, its unit is `USD`, and its description reads "Cost of the Claude Code session". Each data point is labelled with `user.id`, `session.id` and `model`. In the sample, the data point for `claude-4-sonnet-20250514` had the value 0.000297.

**Step 3: Start the monitoring stack.** Clone the configuration repository that the guide points to and bring up its containers.

```bash
git clone https://github.com/katchu11/claude-code-guide
docker-compose up -d
```

**Step 4: Switch from the console exporter to OTLP.** OTLP is the exporter setting that sends metrics over the network to an endpoint. The guide uses gRPC and the local port 4317.

```bash
export CLAUDE_CODE_ENABLE_TELEMETRY=1
export OTEL_METRICS_EXPORTER=otlp
export OTEL_EXPORTER_OTLP_PROTOCOL=grpc
export OTEL_EXPORTER_OTLP_ENDPOINT=http://localhost:4317
claude
```

When the endpoint requires authentication, add one more variable before launching `claude`:

```bash
export OTEL_EXPORTER_OTLP_HEADERS="Authorization=Bearer your-token"
```

That header is optional and is commented out in the guide's own example.